Tracy AI Interviewer, Qode's AI interviewer, has two groups of uses according to its Claude marketplace listing. The first is hiring, recruiting and candidate screening, for which it runs one-to-one AI video and audio interviews. The second is user research and customer interviews, where it holds a natural two-way conversation with each participant.